"I'll flag more use cases as conditional rather than approved, surface more AIA follow-ups, and recommend more conservative vendor AI redlines" is the sample explanation for shifting risk posture from middle to conservative in Anthropic's AI Governance plugin, where AIA means AI impact assessment. A second sample covers adding an escalation contact: every skill that routes escalations (`/use-case-triage`, `/vendor-ai-review`, `/reg-gap-analysis`) then includes the person on the relevant risk bands. Both samples appear in the claude-for-legal skill `/ai-governance-legal:customize`.